Two engineers at a wine distributor disagree about their Claude add-ons. One wants them pulled from the team's GitLab repository. The other wants a script that can push fixes and remove retired ones directly. They propose doing both on the same collection.

A Claude Enterprise plugin marketplace, the container that holds plugins, has one source. With `manual`, plugins are uploaded. With `github`, `gitlab` or `public_git`, they are synchronized from a Git repository that the marketplace's owner connected.

Choosing `gitlab` rules out the script. Nothing can be uploaded to a synchronized marketplace, and the Plugins API cannot delete its plugins, because the next synchronization would undo either change. Fixes and removals are made by changing the repository. If direct uploads and deletions through the Plugins API matter more, the plugins belong in an organization-owned `manual` marketplace.